# Decision Guide: Which Isolation Technology Should Wrap a Claude Agent?

Four isolation technologies are available for running Claude Code or an Agent SDK application. One arrangement holds for all four: Claude Code, or your Agent SDK application, runs inside the isolation boundary, whether that boundary is a sandbox, a container or a VM. The controls limit what the agent can access from in there.

| Technology | Isolation strength | Performance overhead | Complexity |
| - | - | - | - |
| Sandbox runtime | Good (secure defaults) | Very low | Low |
| Containers (Docker) | Setup dependent | Low | Medium |
| gVisor | Excellent (with correct setup) | Medium/High | Medium |
| VMs (Firecracker, QEMU) | Excellent (with correct setup) | High | Medium/High |

**Is this a single-developer or CI/CD use case?** Start by considering [sandbox-runtime](https://github.com/anthropics/sandbox-runtime). It enforces filesystem and network restrictions at the OS level without containers, and its proxy is built in. You write no Docker configuration, build no container images and set up no networking. For many such use cases it raises the bar significantly for minimal setup.

**Does the deployment require stronger isolation?** Containers and VMs are the options for that case. A Docker container's strength depends on how you set it up.

**Does your threat model demand kernel-level isolation?** Choose gVisor or a separate VM. Processes under sandbox-runtime share the host kernel, which a VM does not, so a kernel vulnerability could theoretically let them escape. Some threat models can accept that risk. The cost of the stronger options appears in the table: medium/high overhead for gVisor and high overhead for VMs, and both earn their "excellent" rating only when set up correctly.